**Q: Claude Code error with Workforce Identity sign-in: `one of these is missing, too long, or can't be used`, naming `audience, userProject, authFlow, oidc`. What format does it want?**

An admin checks these fields on the **Connection** page of the Enterprise Admin Console.

**Workforce Identity audience** must be filled in, in this form:

```
//iam.googleapis.com/locations/global/workforcePools/POOL/providers/PROVIDER
```

**Workforce Identity IdP (OIDC)** needs **Client ID**, plus either **Issuer URL** or both **Authorization URL** and **Token URL**. Every one of those addresses starts with `https://`.

**Workforce Identity billing project**, if you filled it in, must be a Google Cloud project ID or project number.

Until the fields are corrected, Claude Code refuses each prompt.